# Annotated response: what creating a plugin version returns

Uploading a version through the Plugins API, which is limited to Claude Enterprise organizations, produces an object like this one (`components` is shortened to one entry):

```json
{
  "type": "plugin_version",
  "id": "pluginver_01Jd5sK2nQ8wE4rT6yU1iO3p",
  "plugin_id": "plugin_01Hq3vX8kZcN2mB7pR4tY9wL",
  "display_name": "Sales Toolkit",
  "description": "Account research and call prep for the sales team.",
  "manifest_version": "1.5.0",
  "release_notes": "Adds the call-prep command.",
  "created_by": { "type": "api_actor", "api_key_id": "apikey_01Nq9vN6rT2zH7uW4bX5mR8s" },
  "content_scan": { "status": "processing", "assessment": null, "reason": null },
  "components": [{ "type": "mcp_server", "name": "crm", "description": null }],
  "reach": "remote",
  "created_at": "2026-09-15T14:12:30Z"
}
```

**Identity.** `type` is `plugin_version`, `id` begins with `pluginver_`, and `plugin_id` names the parent. The object describes an immutable snapshot of the files from this one upload.

**Mirrored fields.** Six fields also appear on the plugin object, where they describe the served version: `display_name`, `description`, `manifest_version`, `content_scan`, `components` and `reach`. Here they describe this version alone.

**Upload details.** `release_notes` echoes what you sent and appears in claude.ai's version history. `created_by` records who uploaded the version.

**Scan state.** Right after an upload, `content_scan` can still be `processing`, with a `null` assessment and reason.

**What it does not settle.** To learn whether members receive this version, read the plugin and check whether its `served_version_id` equals the `id` above. The expected answer follows from the pin, which fixes a plugin to a chosen version. With no pin, the version is normally served from the moment it is stored, although members can lose the plugin when content scanning is on. With a pin, it stays stored and unserved until someone chooses it.